**Worked example: predicting which MCP servers load under an allowlist**

An organization runs Claude Desktop on 3P. Its administrator sets `allowedPluginMcpServers` to a list with one entry, sets `isLocalDevMcpEnabled` to `false`, and leaves `deniedPluginMcpServers` unset. No separate Claude Code policy is deployed to replace the resulting managed policy. A developer opens a Code session with seven MCP servers available.

| Server | Result |
| - | - |
| Defined in the project's `.mcp.json` | Doesn't load, because the allowlist key excludes user-defined servers |
| Marketplace plugin, remote, URL matches the entry | Connects |
| User-installed plugin, remote, URL doesn't match | Doesn't connect |
| Marketplace plugin, local (stdio) | Not admitted |
| Listed in `managedMcpServers` | Loads |
| From the organization plugins directory, not packaged as `.mcpb` or `.dxt` | Loads |
| An `.mcpb` file in that directory | Doesn't start, because `isLocalDevMcpEnabled` is also `false` |

Since `deniedPluginMcpServers` is unset, the app sets no `deniedMcpServers` list. An empty list would give the same result.

Two variations show where the boundaries lie. If the administrator empties `allowedPluginMcpServers`, the matching marketplace server drops out too, because an empty list admits no server from marketplace or user-installed plugins. Managed servers and the directory's unpackaged server remain.

If the administrator instead removes `allowedPluginMcpServers` and keeps `isLocalDevMcpEnabled` at `false`, the rule becomes a limit on local servers, and both plugins' remote servers connect. Managed servers and organization-directory servers aren't subject to that limit. The directory's `.mcpb` and `.dxt` files are the exception and remain subject to it.